**Tracking an agent from a queue worker or webhook handler**

A queue worker or webhook handler that drives a Claude Managed Agents session may want to avoid keeping a connection open, and it may be restarted while the agent is still busy. What fits is a stateless method that carries on after a restart, and polling the session's events with `events.list` provides that. In exchange, you accept slower and less visible feedback: updates appear only as often as you poll, and during a lengthy turn the session can seem silent right up until it finishes.